**In VS Code, how do I branch a Claude Code chat from where it is now, and where can I see which workflows are running?**

Two slash commands handle this, both added to Claude Code in VS Code by version 2.1.330 on November 20, 2026.

To branch the chat, type `/fork`. It forks the conversation after its last reply, so the fork begins from the point the conversation has reached.

To look at workflows, type `/workflows`. It opens the agent map with running workflows.

If either command is missing, check whether your Claude Code version is older than 2.1.330.